Customer complaints are how the developer of a home-repair quoting tool currently finds out that someone has turned off the company's encryption key. He then refreshes a test page by hand to see when Claude starts answering again.

Organization webhooks, in beta on the Claude API, can replace both habits. For a customer-managed encryption key (CMEK), which lives in your key management service (KMS), an organization with webhooks can get one event after someone disables the key or removes Anthropic's access, and another event when the key works again. He can use the first to alert the team and the second to resend failed requests, which aren't retried automatically.

In some cases an encryption key event might not arrive. His code should therefore also watch for the Messages API's 400 error with the code `cmek_key_disabled`, which requests return while the key is disabled.